Moving an agent between cloud providers need not cost Claude its ability to save and reread notes across sessions. Microsoft Foundry, Claude Models on Google Cloud (Google managed), Claude Models on Google Cloud (Anthropic managed), Claude Platform on AWS, Amazon Bedrock (bedrock-runtime), Amazon Bedrock and the Claude API all offer that ability on the same terms. On each of the seven it is Available through the Messages API for all models. The feature that provides it is the memory tool.